**So here's our setup: Claude Fable 5.1 handles most turns, an older, cheaper model takes the occasional easy one, then we go back. Does that detour wreck the earlier reasoning?**

Nothing is lost, provided your client keeps the history intact. When the conversation returns to Claude Fable 5.1 on the Claude API, it reads every `thinking` block again: those from before the switch, the one the older model wrote, and those created after the return. In a four-turn test, a Claude Fable 5.1 block created after the older model's turn was valid, and the intervening turn did not break the chain of Claude Fable 5.1 blocks. Sending that same history to the older model (Claude Opus 5 or Claude Fable 5) drops exactly the Claude Fable 5.1 blocks and keeps the older model's own.